# Decision guide: which Analytics tool answers your usage question?

The **Analytics** page in the Claude government organization admin portal gives organization owners more than one way to look at usage. The right choice depends on how old the data is, how many people must be listed, and who reads the result.

**The usage is older than 90 days.** Use the **Breakdown** tab (beta). The page's **Usage** section offers time windows from **24 hours** to **90 days**, so it cannot reach earlier activity. **Breakdown** can display days further back than that, although any single range you request there spans 31 days or fewer.

**You want specific dates split along one dimension.** **Breakdown** fits here as well. For the days you pick, it presents usage and estimated spend per member, per product, or per model.

**You only need the heaviest users in a recent window.** The **Top users** table lists the users with the most tokens. It names up to 100 of them individually and then notes how many more are not listed.

**You need everyone, not just the top 100.** Group the **Breakdown** tab by **Member**, which lists each member who has usage. The Analytics API can also list more than the top 100 users.

**A script will read the numbers.** Use the Analytics API, which provides usage and estimated cost. When both cover the same days, the API and the **Breakdown** tab report matching totals. Either one can disagree with the totals on the **Overview** tab, so do not treat **Overview** as the reference for checking a script's output.